A software developer with several years of backend experience is curious about finance but assumes that at any deal-making firm she would be a small support function, heavily outnumbered by people in suits. She asks a friend whether any firm is built the other way around.

Her friend points to OffDeal, an AI-native investment bank that helps founder-led businesses sell their companies. In Anthropic's case study on the firm, CEO and founder Ori Eldarov said: "I think we're the only investment bank in the world that has more engineers than bankers." He gave the headcount at the time: "We have 5 engineers and 4 bankers right now." The claim to be unique is Eldarov's own opinion. The firm pairs bankers with engineers and uses AI across virtually every stage of a deal, from originating clients to finding buyers, preparing materials and running diligence.